**Finding the gap at one giving level**

A fundraiser who suspects a shortage of qualified prospects at one giving level, such as $100K to $250K, can get Claude to measure it in the Claude app. Claude compares what that level requires with the pipeline that an organization of similar size typically has, states the gap, and lists the two or three usual ways campaigns close it. The action that triggers this is a click on that tier of the inline gift pyramid, Claude's tiered chart of the donations a campaign needs.